Mounting files and GitHub repositories and managing the sandbox lifecycle are jobs that Anthropic performs in a Claude Managed Agents (beta) cloud environment. They pass to you under the other option, along with more duties: operating and hardening the hosts of the worker program that executes tool calls, setting their network limits, and looking after the environment key used for worker authentication. Your own network policy then decides what the sandbox can reach. This set of responsibilities comes with a self-hosted sandbox.